A travel agency's assistant sometimes needs one fare for a customer's quick question and sometimes needs to scan hundreds of fares for the cheapest route. Its developer, Noor, is about to define the same lookup twice under two names, once for the model and once for scripts.

One definition is enough. With Programmatic Tool Calling (PTC) in the Claude API, Claude writes code that calls tools in the code execution environment, and a tool's `allowed_callers` field says who may invoke it. According to the Claude Cookbook tutorial of November 24, 2025, listing both callers makes a tool available to the model directly and to code execution. In Python:

```python
fare_tool["allowed_callers"] = ["direct", "code_execution_20250825"]
```

Noor should do this only if the lookup is safe for programmatic or repeated execution. PTC runs on the beta messages API with `"advanced-tool-use-2025-11-20"` in `betas`.